**Summaries versus single-group results for Claude Code RBAC group settings**

Two different types describe the Claude Code managed settings of an RBAC (role-based access control) group in the Anthropic Python SDK. Fetching one group with `retrieve` gives `BetaClaudeCodeRBACGroupManagedSettings`. An overview across groups, requested with GET /v1/organizations/claude_code/managed_settings/rbac_groups, gives summaries instead, typed `SyncPageCursor[BetaClaudeCodeRBACGroupManagedSettingsSummary]`. The beta method that produces this overview is `rbac_groups.list(**params)`.

```python
groups = client.beta.organization.claude_code.managed_settings.rbac_groups
overview = groups.list(**params)         # summary items
single = groups.retrieve(rbac_group_id)  # BetaClaudeCodeRBACGroupManagedSettings
```